The ip-legal clearance skill in Anthropic's claude-for-legal repository handles separately the case where it has no similar marks to report but no database search actually ran. For that outcome, its recommended next steps state that a full search is required before the proposed trademark is adopted. The skill also names the databases that need to be searched, so the recommendation is specific about where to look.